A chess coaching site has already uploaded its library of board diagrams to Anthropic's Files API and keeps each returned id in a database table. Yet its C# backend still holds a second copy of every diagram on disk and encodes it again whenever a student asks `claude-opus-5-6` about a position.

The Claude API C# SDK can refer to the uploaded image directly. An image in a message is an `ImageBlockParam`, and its `Source` property accepts three types. `FileImageSource` is the one for this case: it holds the Files API id. The other two are `Base64ImageSource`, for image data encoded into the request, and `UrlImageSource`, for an image at a web address. The developer looks up the diagram's stored id, gives the `ImageBlockParam` a `FileImageSource` holding it, and places that block in the user message's `List<ContentBlockParam>` next to the student's question.